**The written north star**

A north star, in Claude Academy's course "Building Effective Human-Agent Teams," is a team's clear goal. A human-agent team, where people and AI agents work together, needs this goal in written form so that everyone can point to it. Without a clear goal, neither the people nor the agents can be proactive about what is needed next. The written north star is both one of the course's four principles and one of its five readiness checks.